**Detecting a missing container**

*Experienced Go dev here. What's the right "absent" test before reusing the container from a Claude Messages API response? A nil check, a flag, something else?*

Compare the ID with the empty string. The Anthropic Go SDK leaves `response.Container.ID` as `""` when the response has no container, so guard the assignment and copy the value only when it is set:

```go
if response.Container.ID != "" {
    next.Container.OfContainers.ID = anthropic.String(response.Container.ID)
}
```

That snippet assumes `next` is an `anthropic.MessageNewParams` whose `Container` was already built with `OfContainers: &anthropic.ContainerParams{Skills: skills}`, the form for Agent Skills. Without skills, the id would travel in the union's `OfString` variant instead, and the same empty-string check applies before you send it.